A front-end developer, Hannah, has been asked to mock up a chat window for Claude. In her first attempt the page sits blank until the entire reply arrives, and she has not yet worked out how the browser and server should pass messages back and forth.

The Simple Chat App demo in Anthropic's Claude Agent SDK demos repository is a reference for this. It is a chat UI built with React and Express and backed by the Claude Agent SDK. It shows a full conversation loop over WebSocket with streaming responses, which is the behavior Hannah's mock-up lacks.

She clones anthropics/claude-agent-sdk-demos, changes into the Simple Chat App's directory and follows its README. Running it takes Bun (or Node.js 18+) and an Anthropic API key. The app is intended for local development only and should not be deployed to production or used at scale.